A game studio writes all of its instructions for Claude in the same rigid style. Feedback on level designs and the delicate step that publishes a build both get exact numbered commands, and the lead developer suspects that one style cannot suit both jobs.

When authoring Agent Skills, which are instruction packages built around a `SKILL.md` file, the level of specificity should match the task's fragility and variability. This is called setting the degree of freedom, and there are three levels:

* **High freedom:** text-based instructions, for tasks where multiple approaches are valid.
* **Medium freedom:** pseudocode or scripts with parameters, for tasks with a preferred pattern and acceptable variation.
* **Low freedom:** specific scripts with few or no parameters, for fragile, error-prone operations.

Level-design feedback depends on context, so it suits high freedom. The publishing step must follow a specific sequence, so it suits low freedom.